**Does Anthropic's report-writing prompt for Claude Fable 5.2 boil down to "be brief and use bullet points"?**

No. The "Communicating clearly" system prompt text keeps bullets for lists of separate items and asks for a paragraph of flowing prose where ideas connect. It wants concision, but only while the key context stays in.

It also covers order and wording. Key points go in the first few sentences, and progressive disclosure means not referring early to something that is only explained later. Terms or abbreviations made up during the work are out, and the model should say what the thing is. The style is mostly ASD-STE100 Simplified Technical English: short sentences, one idea each, active voice, and the same word for the same thing.